Keeping every useful detail in the context window is not the only way for Claude to know it later. With Claude 4 and later models, information can instead be written to files that survive the end of a session, then read, revised or removed in another conversation. Over many sessions the files grow into a store of knowledge that Claude consults. On the Claude API this capability is the memory tool, and the files it manages live in a directory of memory files.